The standard suggested timing and advice blocks remain the safe choice for a Claude Haiku 4.5 executor whose traffic blends coding with substantial lookup or retrieval. These are Anthropic's general coding-task system prompts for the Claude API's beta advisor tool, which lets an executor model consult a stronger advisor model. The other option is a conditional swap: send Anthropic's alternative Haiku coding block only when a workload-type signal that your application already computes marks the job as coding. A close variant of that block cost roughly 4 percentage points of accuracy on an internal browse-comprehension benchmark.